A git command that discards changes may be blocked in Claude Code 2.1.329 until the working tree is checked. This is the cost of a speed change aimed at large repositories, where most requests now wait less. The shorter wait comes from auto mode, which that release changed to run `git status` less frequently than before.